An admin connecting a service to Claude Tag can get its instructions along with the credential: if the connect form offers a checkbox for including the service's plugin, keep it selected. To cover every place a bundle reaches, go to **What's in it** on the bundle's page, click **Add**, and pick **Plugin**. Either route attaches a plugin, meaning a packaged set of skills, which sessions in the covered Slack channels then pick up on their own.